**Labeling a Python request with a customer's ID**

Each visitor to an online plant shop can ask a Claude-powered care advisor a question, and the developer wants the API's trace of that call to name the customer account. With the Anthropic Python SDK, the way to do it is a `user.id` entry in OpenTelemetry baggage, the key-value pairs sent in the W3C `baggage` header:

```python
from opentelemetry import baggage, context

client = Anthropic()

token = context.attach(baggage.set_baggage("user.id", "4f2a"))
try:
    message = client.messages.create(
        model="claude-opus-5-6",
        max_tokens=1024,
        messages=[{"role": "user", "content": "Hello, Claude"}],
    )
finally:
    context.detach(token)
```

`context.attach` makes the baggage current and returns a token, the call runs inside `try`, and `context.detach(token)` in `finally` runs even if the call fails. Use an opaque ID: the API drops one that contains an email address, and it skips `user.id` for organizations with a HIPAA or FERPA data-handling restriction with Anthropic.